# Annotated program: paging on-call when a vault credential refresh fails

An operations team wants one page, and only one, each time Claude Managed Agents reports that a vault credential could not be refreshed. Anthropic delivers that report as a webhook, a signed POST to the team's endpoint. This Flask program uses the Anthropic Python SDK.

```python
import anthropic
from flask import Flask, request

client = anthropic.Anthropic()
app = Flask(__name__)
seen_event_ids = set()


@app.route("/webhook", methods=["POST"])
def webhook():
    try:
        event = client.beta.webhooks.unwrap(
            request.get_data(as_text=True),
            headers=dict(request.headers),
        )
    except Exception:
        return "invalid signature", 400

    if event.id in seen_event_ids:
        return "", 204
    seen_event_ids.add(event.id)

    data = event.data
    match data.type:
        case "vault_credential.refresh_failed":
            alert_oncall(data.vault_credential_id)
        case "session.status_idled":
            session = client.beta.sessions.retrieve(data.session_id)
            notify_user(session)

    return "", 204
```

**The client.** No secret appears in the code. `unwrap()` takes the `whsec_` signing secret from the environment variable `ANTHROPIC_WEBHOOK_SIGNING_KEY`, so the bare constructor is enough.

**The try block.** The raw body and the request headers go to `unwrap()`. If it raises, the caller receives 400 with "invalid signature" and nothing else runs.

**The duplicate check.** `event.id` identifies the event, not the delivery attempt, so a retry arrives with an ID already in the set. The handler acknowledges it with 204 and skips the work, which keeps the team from being paged twice. The in-memory set stands in for whatever store the application uses.

**The match.** Routing depends on `event.data.type`. A failed refresh passes `data.vault_credential_id` to the team's `alert_oncall` function. An idled session is fetched by `data.session_id` and given to `notify_user`, also the team's own code. The final 204 acknowledges the handled event.